Finding out where a Claude app has room to improve on its eval can justify a whole round of the hill-climbing loop, in which the app is changed, the eval is rerun and the result is recorded. Early on in particular, rephrasing the same prompt sentence once more is not the only option. A round can edit a tool description or adjust an API parameter instead. Such a move is known as trying a different lever.